A speechwriting service copied its whole request object into the slot for each backup model, system prompt and tools included. The Claude API now answers every call with a 400 error.

The slots are entries in the `fallbacks` list of server-side fallback, a beta feature enabled by the header `server-side-fallback-2026-07-01`. An entry accepts five keys and no others: `model`, `max_tokens`, `thinking`, `output_config`, and `speed`. Any additional key causes the 400. The system prompt and tools don't belong there, since they carry over from the request unchanged.

```json
{
  "fallbacks": [
    { "model": "<first permitted model>", "max_tokens": 2000 },
    { "model": "<second permitted model>" }
  ]
}
```

The list must hold 1 to 3 entries, and a count outside that range also returns a 400 error. Each entry gets exactly one attempt before the next entry runs.